Whether setup of the IP Counsel (ip-legal) plugin starts, resumes or is skipped depends on the practice profile, a CLAUDE.md file. A pause comment, `<!-- SETUP PAUSED AT: -->`, leads to an offer to pick up at that section. Leftover `[PLACEHOLDER]` or `[Your Company Name]` markers without that comment mean the template was never completed, so the user is offered a fresh start or a resumption at the placeholders. A missing file triggers the interview, while a fully populated one is skipped unless `--redo` is given. These four rules are instructions to Claude in the `cold-start-interview` skill of Anthropic's claude-for-legal repository.